**My skill's script can dump a huge list of results. The agent sees everything that gets printed, so more is better, isn't it?**

The agent may not see all of it. Many agent harnesses (the software that runs the agent and its tools) automatically truncate tool output beyond a threshold, for example 10-30K characters, and critical information can be lost in the cut.

If a script in an Agent Skill might produce large output, keep its output size predictable. Default to a summary or a reasonable limit, and support flags like `--offset` so that the agent can request more information when it needs it. For large output that doesn't suit pagination, the alternative is to require an `--output` flag that names a file, or `-` to opt in to stdout.